Two colleagues at a property management firm approach automation from opposite ends. Lena has built many workflows and is tired of repetitive assembly. Her new teammate has an unusual task that matches no ready-made example and cannot tell where to begin.

n8n's AI Workflow Builder, a chat tool powered by Claude, offers each of them something different, according to the Claude customer case study on n8n. For experienced users the value is speed: it delivers roughly 80% of a target workflow without manual assembly, leaving engineers the final refinements.

For first-time users it supplies a starting point. n8n has thousands of templates, but many users choose the platform for unique use cases that templates don't cover. Ophir Prusak of n8n's Product Marketing team said: "It helps first-time users get over that initial mental hump of 'I don't know what I don't know.'"